Unsure of one property name, the developer of a dog-grooming booking assistant has stopped typing and is sketching a small program that inspects the SDK's types at run time. The assistant uses the Claude API through Anthropic's C# SDK, and the compiler already offers a quicker check.

The developer writes the best guess into `Program.cs` and compiles. If the member name is wrong, the build reports it within a few seconds:

```
error CS1061: 'X' does not contain a definition for 'Y'
```

Here `X` stands for the type and `Y` for the member that the type lacks, so the message identifies the name that needs correcting. That round trip is faster than any reflection probe, meaning a throwaway program that lists an assembly's members. To make the first guess a good one, a search of the installed package turns up candidate names:

```
strings ~/.nuget/packages/anthropic/*/lib/*/Anthropic.dll | grep -i <term>
```